**Our agent has to drive a desktop app today and probably websites next quarter. Can one vendor's drivers cover both with Claude?**

E2B can. Anthropic's Python and TypeScript SDKs have two toolsets in beta: the computer toolset, through which Claude receives desktop screenshots and uses the mouse and keyboard, and the browser toolset, through which it navigates and reads webpages. Each needs a driver to operate the desktop or browser. For the computer toolset, the partners that publish drivers are Daytona and E2B. Of the four listed partners, only E2B has drivers for both toolsets. Daytona's driver is for the computer toolset, while Browser Use and Browserbase publish drivers for the browser toolset.